**Q: I've run a quoting desk for years, and duplicates are the bane of it. Am I right that Claude for Manufacturing treats a revised RFQ, and even the customer's replies to our questions, as updates to the original inquiry?**

You are right on both counts. The `customer-inquiry-intake` skill tells Claude that when a request for quote (RFQ) revises an earlier one, it should detect the relationship and link the two, and should not create a duplicate inquiry.

Customer answers to open questions go through the same mechanism. They revise the existing inquiry and do not start a new one. An answer is treated as new material: it is extracted like anything else, with its own reference to where it came from, and the bid/no-bid recommendation is then re-scored.